An agent in the Claude Managed Agents beta often needs credentials, for example authentication for an MCP server or an API key for a command-line tool or SDK. The platform accepts these as credentials of type `mcp_oauth`, `static_bearer` or `environment_variable`. The place where they are stored is called a vault, so Vaults is the feature to use whenever an agent's secrets need a home.